**Decision guide: matching a task to a skill in Content Writer Skills - Automations.app**

Content Writer Skills - Automations.app is a Claude marketplace plugin made up of Agent Skills for content writing. The questions below sort four of those skills by the situation that each fits, following the descriptions in the plugin's listing.

**Is the task to tell a customer's story?** Choose `content-case-study-writer`. It drafts customer stories backed by evidence, with quotes that are permission-aware, a before/after scope, attribution and limitations stated transparently.

**Does a draft already exist but read poorly?** The fitting skill is `content-editorial-revision`, which reworks existing drafts for argument, structure, clarity, tone and precision. Its description carries a condition: factual meaning, author intent and approved legal wording are not changed silently.

**Is the concern whether people can follow and use the content?** Turn to `content-accessibility-review`. Written and visual content both fall within its scope, and it looks at accessible wording, headings, descriptive links, equivalent text and instructions that can be understood. The skill makes no claim of formal compliance.

**Is the need a schedule of planned content, not a single piece?** That is an editorial calendar, and `content-editorial-calendar` builds one intended to be useful and sustainable. The calendar sets out content roles, audience needs, dependencies, review owners and measurement checkpoints.

The starting material separates these four into two groups. The case study and calendar skills are described as drafting or building something new, whereas the revision and accessibility skills are described as working on content that has already been made.